Deleted chats and deleted remote sessions behave differently in Anthropic's Compliance API. A chat that a user deletes in claude.ai keeps its place in the list, with `deleted_at` populated, though its content is not returned. A remote session (a session in the cloud) that has been deleted disappears from the list entirely, and calling the messages endpoint for it returns 404.